**Design note: three roads MCP SEP-2322 did not take**

SEP-2322, Multi Round-Trip Requests, is a Model Context Protocol (MCP) proposal created on 2026-02-03. It changed how a server asks the client for something, such as an elicitation (a request for more information), in the middle of a client request like a tool call. Its status is Final, and it is preserved as a historical record, so the current MCP specification is authoritative. Three alternatives were weighed and dropped.

*A bidirectional stream instead of SSE streams.* The authors rejected it because the wire protocol would have become more complicated, for example by requiring HTTP/2 or HTTP/3. Environments that cannot support long-lived connections would have kept their problems, and fault tolerance issues would have gone unaddressed.

*Input requests inside the `tasks/get` response.* In the persistent workflow, which is built on Tasks, `tasks/get` could have delivered the server's questions directly. Under the accepted design, the client sees the status `input_required` and then calls `tasks/result` to obtain the input requests. The split defers to implementations that keep task state on different infrastructure from the tool implementation, and it gives `tasks/get` a consistent latency profile whatever state the task is in. The price was one more round-trip to the server, which the authors said could be optimized later if it became a problem.

*One programming model per deployment type.* Developers might have chosen between a single-process model that kept `await` semantics and a separate multi-process model. That option was declined because it added complexity to the developer experience and made switching between single-process and multi-process deployments more difficult.